**Q: My dashboard shows `claude.project.id` values, but I assumed the project name always came along too. Where is it?**

That assumption doesn't hold. In the telemetry export of Claude Desktop on third-party (3P), the ID in `claude.project.id` (version 20.12914.0 or later) reveals nothing about the project. The name arrives separately as `claude.project.name`, and only in two situations.

For projects you publish through `managedProjects`, chats and tasks always carry the name you gave the project, while Code sessions carry just the ID. For projects that users create themselves, the name is sent only when `otlpContentCapture`, the key that selects which content gets exported, includes the `userPrompts` category.